A request to Claude without prompt caching enabled leaves nothing behind for the next request. Claude tokenizes the prompt (breaks it into smaller units), creates embeddings (mathematical representations of those units), adds context from surrounding text and generates the reply. Once the response is sent, it discards all of that computational work. Whatever arrives next is processed from the beginning, even when it contains the same text.